An agent in Claude Managed Agents (beta) may get an error result from `web_fetch`, or find a site missing from `web_search` results, when its cloud environment uses `limited` networking. Both tools run on Anthropic's servers, yet they follow the same allowlist as the sandbox: fetches to unmatched hosts fail, and search results from those hosts are dropped. That allowlist is `allowed_hosts`, and adding a host there for the web tools also lets the sandbox reach it.